Any single notification about an agent session might fail to reach you, so monitoring for Claude Managed Agents (beta) should not depend on notifications alone. Run a recurring job that lists sessions and examines those that are idle. With async tools, the job should also examine sessions in the `running` state, since calls there can be waiting for your answer. The notifications themselves arrive as Managed Agents webhooks, and each delivery's signature must be verified.